An engineer's employment contract gives her company rights in what she creates, and she wants to send an improvement to Claude for Legal. Section 4, Legal Entitlement, of the project's Individual Contributor License Agreement v2.2 has her represent that she is legally entitled to grant the license. Where an employer has rights to intellectual property she creates that includes her Contributions, she represents that one of three things is true. She has received permission to make Contributions on behalf of that employer, or the employer has waived such rights for her Contributions to Anthropic, PBC, or the employer has executed a separate Corporate CLA (Contributor License Agreement) with Anthropic. She needs one of these in place to make the representation truthfully.